A three-clinic physiotherapy business planned to automate account security someday, and its part-time developer never requested an API key. Now a receptionist reports a laptop missing from her car.

No code is needed today. An owner of the Claude Enterprise (claude.ai) organization can open the Members page of the organization settings at https://claude.ai/admin-settings and choose **Sign out everywhere** for her. The action matches the Admin API's beta endpoint `POST /v1/organizations/users/{user_id}/sign_out`: it ends the same sign-in sessions, trusted devices and OAuth tokens, and it removes the same push-notification registrations.

One case is excluded. An owner can't apply the action to their own account. If the missing laptop were the owner's, they would sign out their sessions from their account settings in claude.ai.